For the question of whether HIPAA readiness extends to letting Claude cite documents you retrieved yourself, the listed answer is that the feature is eligible. The endpoint this applies to is `/v1/messages` with a `search_results` source. Claude Platform calls the feature search results, and requests use it by including blocks of type `search_result`, which contain only text and are available on every model.